**Session threads: what is isolated and what is shared**

A session thread in Claude Managed Agents (beta) is a context-isolated event stream with its own conversation history. In a multiagent session, each agent runs in a session thread of its own. The isolation covers context, not the working environment: all agents in the session share the same sandbox, the same filesystem, and the same vault credentials.